**Checking a lost-property matcher where "no match" is often right**

An airport's lost-property desk uses the Claude API to match passenger descriptions against its inventory of found items. For many descriptions the correct result is that nothing matches. The developer's eval (a fixed set of scored test cases) marks a case correct when the returned list of matches is empty.

Whenever "none" is a valid answer, as in detection, classification and retrieval tasks, the grader that scores each response needs a specific check: does it separate an asserted negative from a missing answer? A response saying "no item matches this description" is an answer, just as "no vulnerabilities found" is an answer from a code scanner. An empty, crashed, truncated or unparseable response has not answered at all. The developer should read the grader's code and confirm that these two situations receive different labels.